**Q: My Zoom General App only handles regular meetings. I can leave the webinar RTMS events unchecked, correct?**

Correct. The `zoom-rtms` skill in the partner-built Zoom plugin marks the webinar events for Realtime Media Streams (RTMS) as needed only if you use webinars. A General App subscribes to the two meeting events:

- `meeting.rtms_started`
- `meeting.rtms_stopped`

Should the app take on webinars, add the matching pair as well:

- `webinar.rtms_started`
- `webinar.rtms_stopped`

All four are selected in the app's Add Events step at marketplace.zoom.us by searching for "rtms", after Enable Event Subscription has been turned on under Features -> Access.